Yuki builds internal tooling and wants a link on her team's dashboard that opens Claude Code in VS Code with a request already attached. Today, developers copy a sentence from the dashboard, switch to the editor, open a tab and paste it.

Claude Code 2.1.72, released on March 10, 2026, added a URI handler for VS Code that opens a new Claude Code tab programmatically:

```
vscode://anthropic.claude-code/open
```

The handler accepts two optional query parameters, `prompt` and `session`. For the dashboard, Yuki can pass the request text in `prompt`:

```
vscode://anthropic.claude-code/open?prompt=review%20the%20build
```

Because both parameters are optional, the bare URI is enough when she only wants a new tab. The handler belongs to the VS Code integration of Claude Code.